The team behind a hotel booking chatbot uses Claude Platform on AWS and brings its own storage. A new operations engineer is writing the runbook and needs one line: for how long after a guest's message is the encrypted copy of the exchange meant to be kept?

That encrypted copy is Sealed Safety Data, part of Enterprise Frontier Safeguards (EFS), which is in beta. It holds prompts, responses, and model reasoning, encrypted in Anthropic's format for automated safety monitoring. The team can't read it, although the storage is theirs.

On Claude Platform on AWS, the retention period for Sealed Safety Data is up to 28 days after the request is sent. The runbook line should keep both details: "up to" marks 28 days as a maximum, and the clock starts at the sending of the request.